Whether to finish creating a workspace depends on what the Claude Console offers and on your retention arrangement. With a selectable card, pick it, your bucket for both storage settings, and your key if any, then create. Without one, an organization on Legacy Zero Data Retention (ZDR) stops before creating anything, checks that its bucket passed **Test setup**, and, if it passed, contacts its Anthropic account team. Everyone else creates the workspace and selects the card on the Data retention page, switched from **Organization** to the workspace. The card is **Enterprise Frontier Safeguards** (beta) on Claude Models on Google Cloud (Anthropic managed).